**Reasons an offering on Claude Platform is non-promptable**

Offerings built on Claude Platform are classified as promptable or non-promptable by what end customers, the users of a developer's product, are able to do. Each typical non-promptable offering comes with a reason, and the reasons concern either the output, the instructions, or both.

*Fixed output* covers products such as catalog copy and bookkeeping labels. With product descriptions, the end customer browses a catalog and reads descriptions written from the developer's product data. With expense categorization, the end customer submits a transaction and receives a category from the developer's list.

*Limited output* applies where the end customer writes freely but the result is confined. Travel search is the typical case: a traveler describes a trip in their own words, and the product returns hotels or flights from the developer's inventory.

*Limited instructions* describes the typical meeting recap, in which end customers hold a meeting and get a summary of it. This classification holds if only the developer writes the instructions and end customers can't add to or change them. The recap is promptable if end customers can get open-ended output by tailoring the instructions in their own words, prompting edits to the recap, or opening a chat.

*Limited instructions and output* together explain the fraud check. The end customer makes a purchase, and the response is "Approved" or "declined".

| Offering | Reason it is non-promptable |
| --- | --- |
| Product descriptions | Fixed output |
| Expense categorization | Fixed output |
| Travel search | Limited output |
| Meeting recap | Limited instructions |
| Fraud check | Limited instructions and output |